**What information can I attach to each prompt my MCP server lists? I'd like a friendly label and maybe a little icon.**

Both are supported. In Model Context Protocol (MCP) specification version 2026-07-28, an entry in the `prompts` array of a `prompts/list` result can carry `name`, `title`, `description`, `arguments` and `icons`. The `name` is the unique identifier, while the optional `title` is your human-readable label. The specification's example is a `code_review` prompt with a required `code` argument:

```json
{
  "name": "code_review",
  "title": "Request Code Review",
  "description": "Asks the LLM to analyze code quality and suggest improvements",
  "arguments": [
    {
      "name": "code",
      "description": "The code to review",
      "required": true
    }
  ],
  "icons": [
    {
      "src": "https://example.com/review-icon.svg",
      "mimeType": "image/svg+xml",
      "sizes": ["any"]
    }
  ]
}
```

Here the argument has `name`, `description` and `required`, and the icon has `src`, `mimeType` and `sizes`.